# How to verify a Claude Tag authorization server connection

Use this procedure after connecting an OAuth 2.0 authorization server under **Federated agent access** in the Claude Tag admin settings. The console's automatic connection check doesn't run for token endpoints, so you confirm the setup with a real request.

1. **Pick a channel where the connection applies.** Claude uses it only where its access bundle applies, within the limits for channels with guests and Slack Connect channels. If you created the bundle in the connect dialog, choose its places first, because until then it applies nowhere.

2. **Stay out of direct messages.** An authorization server connection is a federated connection, and federated connections work only in agent sessions, such as a Slack channel. A direct message with `@Claude` is a personal session, and a test there won't work.

3. **Start a new thread and request a small read:**

```text
@Claude call GET /openapi.json on https://api.example.com and tell me what the API offers.
```

4. **Read your authorization server's logs.** Look for a JWT bearer grant whose identity token has your **Subject prefix**, the value that your organization's token subjects (`sub`) start with.

5. **Read your API's logs.** Look for a request that carries the access token your server issued for that grant.

Both log entries together show that the exchange happened and that the issued token reached the API.

When the grant is refused, asking Claude for the cause won't help. Claude sees only that the request failed, and the explanation is your authorization server's own error. Claude never shows `error_description` to anyone, so have the server log its reason for each refusal.